**So once Jumpcut switched ScriptSense to Claude, the coverage started catching subtler things like jokes and unstated motives. Is that right?**

That's what Jumpcut reported. According to Anthropic's case study, which names Claude 3 Opus as Jumpcut's model, the company observed a dramatic increase in both the quality of its generated script coverage and in reported user satisfaction after integrating Claude into ScriptSense, its screenplay analysis product. The coverage began picking up nuances in complex screenplays that had previously been missed. The examples given are certain types of humor and implied character motivations.